**Questions and answers: Anthropic's partner on AI Fluency for K-12 Educators**

*Did Anthropic create the course alone?*

No. The Claude Academy course AI Fluency for K-12 Educators came out of a partnership, and the two partners are Anthropic and Teach For America.

*What kind of organization is Teach For America?*

It is a leadership development organization. The people it serves are those who want to co-create a more just world alongside young people in their communities.

*What mission does it pursue?*

Three verbs carry the mission: find, develop, and support. Teach For America sets out to find, develop, and support extraordinary leaders, with the aim of transforming education and expanding opportunity for all children.

*How large is its network?*

The alumni network numbers over 72,000 people. That figure counts Teach For America alumni, so it describes the partner organization and should not be read as a number of course participants.

*What outcome does it work toward for children?*

Teach For America works to ensure that every child has the foundation to learn, lead, and thrive.

*Which organization should be named if a colleague asks who worked with Anthropic on its course for K-12 educators?*

Teach For America is the answer. A complete one-sentence reply would be: "AI Fluency for K-12 Educators on Claude Academy is the result of a partnership between Anthropic and Teach For America, a leadership development organization with a network of over 72,000 alumni."